Say that branch pushes and environment-gated deployments from `your-org/your-repo` must both reach the Claude API under one Workload Identity Federation rule. Their GitHub Actions tokens differ in the last segment of `sub`, which is `ref:...` for the former and `environment:...` for the latter (pull requests end in `pull_request`). Matching multiple event types from one repository is the only reason to loosen an Anthropic federation rule, which should otherwise be as specific as the workload allows. The loosened setting is `"subject_prefix": "repo:your-org/your-repo:*"`, and it goes together with a constraint on `claims.ref`.